`run_continuous()` and `run_once()` are the two operating modes of the Accounting Email Listener, a Python Gmail script in the email-agent demo of anthropics/claude-agent-sdk-demos. Continuous mode is the default and checks for new mail every 5 minutes. Single run mode performs one pass and exits, which is useful for cron jobs. The mode is switched by editing the `main()` function in `accounting_email_listener.py`:

```python
# For continuous monitoring (default):
listener.run_continuous(check_interval_minutes=5)

# For single run:
# listener.run_once()
```